# `This conversation is too long to continue` on earlier Claude Desktop versions

`This conversation is too long to continue. Start a new session, or remove some tools to free up space.` is what a task shows on Claude Desktop versions earlier than 2.37337 when automatic compaction fails. Compaction shortens a conversation by summarizing it, and here the summary request failed. In Claude Desktop on third-party (3P) with an LLM gateway, newer versions show the same failure as the `Your context window is full` card.